**Q: My Python app calls Claude for long answers, and sometimes the response stops before it's finished. Do I have to write my own loop to continue it?**

You don't. The Anthropic Python SDK includes `BetaAutoResumeMiddleware`, which finishes turns that stop early so that a single call returns the whole turn. It reacts to three kinds of stop: the response reaching `max_tokens`, the server timeout, and `pause_turn`. In each case the middleware sends another request that continues where the response stopped.

Some requests can't be rescued this way. The Claude API cannot resume most requests that have a small `max_tokens`, `stop_sequences`, an output format or a strict tool. If your calls use any of these, don't count on a stopped turn being continued.